**Can I use my Console Admin API key to save EFS buckets?**

*Registering the key and saving buckets are Admin API calls, so my Admin API key from the Console should cover it, right? This is our platform setup on Google Cloud.*

No. Those calls do go through the Admin API, but a Console Admin API key can't save buckets or keys for Enterprise Frontier Safeguards (EFS, in beta) on Claude models on Google Cloud. Sign in with admin access through the `ant` CLI:

```bash
unset ANTHROPIC_API_KEY
ant auth login --profile admin --admin
export ANTHROPIC_AUTH_TOKEN=$(ant auth print-credentials \
  --profile admin --access-token)
```

The first line clears any API key from your shell, the second logs in under a profile called `admin`, and the third exports that profile's access token for the storage setup calls.